**Q: Two of our projects need ZDR requested, one calling api.anthropic.com directly and one on Claude Platform on AWS. Same contact for both?**

The contacts differ. Zero data retention (ZDR) keeps prompts and responses from being stored at rest after the API response is returned, except where needed to comply with law or combat misuse. You request it by platform:

- **First-party Claude API (`api.anthropic.com`):** contact the Anthropic sales team at https://claude.com/contact-sales.
- **Claude Platform on AWS:** ZDR is available on request, and your Anthropic account representative is the person to ask to enable it.

So the direct API project goes through sales, and the Claude Platform on AWS project goes through your account representative.